**Q: How does the teacher guide handle wrong answers? Same reteach advice for all of them?**

No. In the teacher guide of Anthropic's `k12-check-for-understanding` skill, each distractor (an incorrect answer choice) has its own table row. The row first states observably what the student did and then classifies the response.

A prerequisite gap names the prior-grade content that is not yet secure. Its next step is the specific prior standard code and the sub-skill to revisit. An on-grade confusion names which part of the standard's demand is at issue. Its next step is a sub-skill or representation that is distinct from every other row.

The middle cells follow these patterns:

```html
<td>[What the student did, observably] — prerequisite gap: [prior-grade content not yet secure]</td>
<td>[What the student did, observably] — on-grade confusion: [which part of this demand]</td>
```